A help-desk technician, Amara, receives files from customers with names full of commas, semicolons and quotation marks, and she wants to attach them to Jira Cloud tickets with curl.

The jira-api skill's reference in Anthropic's claude-tag-plugins repository warns that curl reads `,`, `;` and `"` in a name as more files and options. It says never to write `file=@NAME` or put the original name in `filename=`. Instead, send the file on stdin with a plain name typed by hand and its `type`, using `application/octet-stream` if unsure.

For a file someone else named, it says to get the path into `$f` with `find DIR -type f`, which skips symlinks, and redirect with `< "$f"`. `URL` here is the issue's `/rest/api/3/issue/{keyOrId}/attachments` address:

```
curl -u "email:api_token" \
  -F "file=@-;filename=upload.bin;type=application/octet-stream" \
  -H "X-Atlassian-Token: no-check" URL < "$f"
```